The "1099 eligible" vendor filter in QuickBooks can come back nearly empty, and the tax-season-organizer skill in Anthropic's small-business plugin lists this as a common issue. Its guide notes that many QuickBooks users do not tag vendors as 1099-eligible. When the filter returns few or no results, Claude is told to pull all vendors with significant payment totals, let the user or accountant classify them, and note this in the output.